Three or more look-fors accompany each investigation phase of a science lesson, telling the teacher which student behavior to watch for, why that behavior matters for the three-dimensional standard and what to do about it. Discussion phases have a parallel requirement: their prompts must be specific and science-based, since generic prompts are ruled out. Anthropic's `k12-lesson-plan-creation` skill sets both requirements for the Lesson sequence section of its science plans across all grade bands.